Mei heads a small architecture studio and is drafting a working agreement for the coming year. The studio plans to have AI agents support the group rather than individual designers, and she wonders which habits and ground rules her colleagues should adopt so the agents can actually be useful. Guessing at them seems risky.

One learning outcome of "Building Effective Human Agent Teams (Beta)", a course on Claude Academy, matches her task. It teaches learners to identify the specific team norms that help multiplayer agents support a team effectively. Multiplayer AI is the course's term for the stage beyond single-player use, where AI stops being only a task assistant and the work resembles building a human-agent team. Mei can complete the beta course's 5 lessons in 45 minutes and then write her agreement with those norms in mind.